**Q: What happens to the first doc my Claude agent reads in a long run? Pushed out?**

It isn't pushed out. When an agent runs with no context management, an early document stays in the context window for the whole run. What changes is its position: later tool results, the agent's reasoning and its notes pile up after it, so it ends up behind hundreds of thousands of tokens and competes with all of that for the model's attention.

In the Claude Cookbook's context engineering notebook (March 20, 2026), the baseline agent read `celegans_review.md` at turn 1. The run fit a 1M-token window, the size Claude Sonnet 4.6 and Claude Opus 4.6 provide, and ended at 335,279 tokens with that document still present but deeply buried.